Amara is taking over the gateway machine for her team's Claude Code sessions and is listing the keys that live on it. She also found a certificate inside the session containers and wonders whether it is the same material.

The machine runs the self-hosted Agent Proxy, which has:

- the Agent Proxy key, which identifies the proxy to Anthropic
- any secrets that the team keeps on the machine
- the key of its interception CA, the certificate authority whose key lets the proxy decrypt sessions' requests

The proxy also sees the secret that a runner starts with. A runner is the pod, VM, or container that registers with Anthropic and takes a session.

As for the containers, sessions get only the interception CA's certificate. The CA's key stays with the proxy, so Amara lists it under the gateway machine alone.